**Couldn’t validate that repository** is the error that the Claude plugin directory's developer portal shows when, among other causes, a file or folder name isn't valid on both Windows and macOS. Validation stops, so the form shows this single error and no findings. The naming rules are: no colon, no trailing dot or space, no Windows device name such as `con.md` or `prn`, and no two names that differ only by capitalization.